One vendor sells a real estate market briefing tool that customers deploy on their own cloud of choice. The briefings save tokens by having Claude discard irrelevant search results with code, and the vendor must tell each customer whether that works in their environment.

The capability is dynamic filtering in the Claude web search tool (`web_search_20260209` and later, with Claude 4.6 and later models or Claude Mythos Preview). It is offered on these platforms:

* The Claude API
* Claude Platform on AWS
* Claude Models on Google Cloud (Anthropic managed)
* Microsoft Foundry deployments hosted on Anthropic

Claude Models on Google Cloud (Google managed) has only the basic tool, `web_search_20250305`, with no dynamic filtering. Microsoft Foundry is otherwise listed as basic-only as well. For those customers the vendor's code should send the basic definition in JSON:

```json
{"type": "web_search_20250305", "name": "web_search"}
```